A physiotherapy studio's office manager likes the way the questions are arranged on the fillable new-client sheet that Claude produced yesterday. The colors are generic, though, and the studio's logo is missing. He is tempted to start again from scratch.

Starting over isn't necessary. After Claude creates an interactive PDF form, follow-up prompts in the conversation can specify further design or formatting changes. He uploads the logo and brand colors and writes:

```
I've uploaded our company logo and brand colors—can you update the PDF to include both? Keep the current layout but match our style guide.
```

The instruction to keep the current layout tells Claude which part he is happy with, while the uploaded files give it the branding to apply.